Nadia, a mobile developer, opens a session from agent view in Claude Code and is told permission was denied, although she hasn't changed any permissions:

```text
Couldn't start the background service: spawn background service: EACCES: permission denied, posix_spawn '/usr/local/lib/node_modules/@anthropic-ai/claude-code/bin/claude'
```

Claude Code couldn't run its own binary to start the background service, the process that hosts background sessions. On an npm installation like Nadia's, the usual cause is that `npm install -g @anthropic-ai/claude-code` was replacing the binary at that moment. She didn't have to run it herself, because the auto-updater may have.

Had she started a session with `/background` or `claude --bg`, the same reason would have appeared inside `Couldn't reach the background service (...)`. Nadia waits a few seconds and opens the session again. If the error persists with no npm install running, she checks the permissions of the binary and its directory, or reinstalls Claude Code.